**Migration guides on Claude Platform: an overview**

A migration, in the context of Claude Platform, is the move of an application from a previous Claude version to one of the latest Claude models. Anthropic supports that move with written migration guides, which are part of the Claude Platform documentation and are organized by the model that the developer is moving to.

Four guides exist. The first covers two models, Claude Fable 5.2 and Claude Mythos 5.2. The second is devoted to Claude Opus 5.6, the third to Claude Sonnet 5.6, and the fourth to Claude Haiku 5.5. Five models are therefore spread over four guides, and the count differs only because Fable and Mythos are treated together.

The version numbers in these titles are not uniform. A reader who expects one number for the whole set of latest models will find three instead:

| Version | Models at that version |
|---|---|
| 5.2 | Claude Fable, Claude Mythos |
| 5.5 | Claude Haiku |
| 5.6 | Claude Opus, Claude Sonnet |

Sharing a version number does not imply sharing a guide. Claude Fable 5.2 and Claude Mythos 5.2 have both a number and a guide in common, whereas Claude Opus 5.6 and Claude Sonnet 5.6 have the same number but separate guides. A developer locates the right guide by the full model name, meaning the family together with its version.